**Suppose I sign the Claude for Legal contributor agreement and later learn that something I stated in it isn't quite true. My understanding is that I'm supposed to tell Anthropic. Correct?**

Correct. In section 8 (Notification) of the Claude for Legal Individual Contributor License Agreement v2.2, you agree to notify Anthropic, PBC of any facts or circumstances you become aware of that would make the agreement's representations inaccurate in any respect. Representations are the statements you make by accepting the agreement. Section 4 has you represent that you are legally entitled to grant the license, and section 5 that each Contribution is your original creation. The duty covers what you become aware of, and the phrase "in any respect" sets no minimum size for the inaccuracy.